# How to make your own Claude Code sessions stricter than managed settings

Managed settings, which your organization deploys, usually override your files. For certain keys that restrict a session, Claude Code honors your stricter value anyway. These steps use the user settings file, which covers all your projects on the machine.

1. **Add the values to `~/.claude/settings.json`.**

```json
{
  "isolatePeerMachines": true,
  "permissions": {
    "denyInsteadOfPrompting": true,
    "blockReadsOutsideWorkingDirectories": true,
    "blockWritesOutsideWorkingDirectories": true
  },
  "sandbox": {
    "network": { "strictAllowlist": true },
    "filesystem": { "disabled": false }
  },
  "autoMode": { "classifyAllShell": true }
}
```

2. **Compare your version with the minimums.** The override needs v2.1.257 or later for `blockReadsOutsideWorkingDirectories`, v2.1.314 or later for `blockWritesOutsideWorkingDirectories`, v2.1.319 or later for `denyInsteadOfPrompting`, and v2.1.359 or later for `sandbox.filesystem.disabled`.

3. **Know what each line beats.** Every `true` above is honored over a managed `false`. `sandbox.filesystem.disabled` runs the opposite way: your `false` is honored over a managed `true`.

4. **Take care when moving keys elsewhere.** The two block keys work from any scope. `permissions.denyInsteadOfPrompting`, `sandbox.network.strictAllowlist`, `autoMode.classifyAllShell` and `sandbox.filesystem.disabled` override a managed value from the user file or the `--settings` flag. `isolatePeerMachines` accepts those two sources and `.claude/settings.local.json`.

5. **Use the flag for a single session.**

```bash
claude --settings '{"isolatePeerMachines": true}'
```

6. **Lower the effort cap if you want one.** Set `maxEffortLevel` below the managed cap in any scope or through `--settings`. The lowest cap applies in v2.1.267 or later.